Claude Models on Google Cloud (Anthropic managed) authenticates with Google Cloud credentials. Its users do not need the Google Cloud setup for Workload Identity Federation (WIF), the process of registering Google's token issuer with Anthropic, binding a Google service account to an Anthropic service account, and exchanging a Google identity token for a short-lived Claude API access token.